**Loading only the schemas a question needs**

A company's data warehouse may serve finance, sales, product and marketing teams at once, yet a given question can concern just one of them. An Agent Skill that placed every schema in its main file, `SKILL.md`, would load all four into context whenever the Skill was used. Domain-specific organization addresses this: content is divided by subject area so that Claude avoids loading irrelevant material. A question about sales metrics requires only the sales schemas, not finance or marketing data. The result is low token usage and a focused context.

On disk, a BigQuery Skill of this kind is a `bigquery-skill/` directory. `SKILL.md` supplies the overview and navigation, and a `reference/` folder has one file for each domain: `finance.md` (revenue, billing metrics), `sales.md` (opportunities, pipeline), `product.md` (API usage, features) and `marketing.md` (campaigns, attribution).

`SKILL.md` offers two routes into those files. The first is a list of links, each with a few words about what the file holds. The second is an optional "Quick search" section of grep commands for finding a specific metric.

````markdown
## Available datasets

**Finance**: Revenue, ARR, billing → See [reference/finance.md](reference/finance.md)
**Sales**: Opportunities, pipeline, accounts → See [reference/sales.md](reference/sales.md)

## Quick search

Find specific metrics using grep:

```bash
grep -i "revenue" reference/finance.md
grep -i "pipeline" reference/sales.md
grep -i "api usage" reference/product.md
```
````

Asked about ARR, Claude can tell from the summaries that `reference/finance.md` is the file to open.